**Q: Where do production exports, equipment lists and shift calendars end up in Claude for Manufacturing onboarding, and what gets pulled from them?**

After classifying each upload, the `onboarding` skill routes it to a numbered setup step. A tabular export goes to Step 3, which mines source identity, cadence, timezone hints and shift times. An asset or equipment register goes to Steps 3 and 7, where assets, work centers and cells feed vocabulary and machine classes. A routing or cycle-time export goes to Step 7 for setup hours and cycle times by work center, treated as candidate machining data. A shift calendar or HR document goes to Step 4 for the shift pattern, and gives only a hint about the production-day boundary.